Claude Fable 5.2 and Claude Mythos 5.2 take the computer toolset (`computer_toolset_20260801`) wherever computer use, Claude's desktop control tool, is offered. For Claude Fable 5.2 that includes Claude Platform on AWS. Of the older tool versions, both models reject `computer_20251124` on every platform other than Amazon Bedrock, and they reject `computer_20250124` with no exception.